**Getting a whole `Message` from a Claude stream in Java**

Streaming from the Claude API delivers a response as separate events, yet an application may also want a `Message` object like a non-streaming call provides. The Anthropic Java SDK assembles one if every event passes through `accumulate()` and you call `message()` once the stream is done. These methods belong to `MessageAccumulator`, in the package `com.anthropic.helpers`, which you instantiate with `create()`. The code streams a `MessageCreateParams` request through an `AnthropicClient`.

```java
MessageAccumulator accumulator = MessageAccumulator.create();

client.async().messages()
    .createStreaming(createParams)
    .subscribe(event -> accumulator.accumulate(event))
    .onCompleteFuture()
    .join();

Message message = accumulator.message();
```